**Q: Running a bunch of coding agents at once is fun, but honestly it wears me out. I suspect even the people at the center of this feel the same. Am I right?**

You are. In Anthropic's Office Hours interview with DoorDash, Boris Cherny, creator of Claude Code, said this is the most fun he has ever had coding, because he cares most about the result and can now prototype and iterate really fast. He also described the other side: with all these agents running, you are constantly context switching, which he called hard and "a different way of working." Andy Fang, DoorDash's co-founder and CTO, agreed, saying it is "very mentally taxing at times."